**Letting Claude in Slack answer in a channel shared with another organization**

By default, Claude in Slack does not answer in channels that your organization shares with a different one. Allowing it takes an Owner or a Claude Tag admin. If an ordinary channel later becomes shared, any access bundles an admin had attached to it stay in effect, and nobody has to detach and attach them again. Both behaviors came in the Claude Code 2.1.300 release (October 14, 2026), which brought Claude Tag support for Slack Connect channels.